Consider `acme/api` listed as read-only in one Claude Tag Bundle and as writable in a second Bundle. In every Slack channel where the second Bundle grants write access, Claude remains able to write to the repository. An entry in the first Bundle's `read_only_repositories` list therefore does not fully block writes. Both Bundles' lists can be read with the Claude Tag API, a beta limited to Claude Enterprise organizations.